**When every edit in the mods folder asks**

If Claude Code prompts on every single edit inside a session's mods folder, look in that folder for a link to a network path or to a path that can't be read, and remove it. More frequent prompts for edits there are otherwise intended. They began with Claude Code 2.1.326, which also changed sandboxed commands so that they write to fewer folders.